Zoom Video SDK authenticates users who join video sessions with JWT (JSON Web Token) signatures. The Video SDK authorization reference in the partner-built Zoom plugin for Claude, kept in the anthropics/knowledge-work-plugins repository, states that these signatures must be generated server-side. The reason is the SDK Secret, the credential used to sign each token, which must never be exposed in client code.